**List of accessor methods on `TextCitation`?**

*Our style guide prefers try-methods to type switches. Exact names, please.*

The `TextCitation` union, which is the type of each entry in `TextBlock.Citations` in the Claude API C# SDK, has five `TryPick` accessors:

1. `TryPickCitationCharLocation`
2. `TryPickCitationPageLocation`
3. `TryPickCitationContentBlockLocation`
4. `TryPickCitationsSearchResultLocation`
5. `TryPickCitationsWebSearchResultLocation`

Watch the spelling, because it changes partway down the list. The first three use the singular `Citation`, and the two search-related names use the plural `Citations`. These methods are an alternative to `switch (citation.Value)`, so either style reaches the underlying citation. Guard the loop with `text.Citations ?? []`, since the property is null on a block that cites nothing.